**I'm just starting out in the lab. What sorts of things does Anthropic's Bio-Research plugin say are bound to go wrong in research?**

The plugin's Adversity Response Planning skill gives six reasons why it considers adversity inevitable. Three concern the science itself: technology doesn't work as advertised, biological assumptions prove false, and results don't support the hypothesis. The remaining three come from the circumstances around a project. The researcher may get scooped, a key collaborator may leave, or funding may run out.